**Getting credentials into a Managed Agents vault**

A vault applied with `ant apply` still needs its secrets, because that command handles only the container and never what goes inside. A deployment, in turn, cannot point at the vault's file and must be given vault IDs. The Daily brief quickstart in anthropics/claude-quickstarts solves both problems in one script. Its two credentials are created through `ant beta:vaults:credentials create`, and the vault ID is placed in the `vault_ids` field of `deployment.md`, all by `agents/setup.sh`.